**Why a combined GET and POST tool fails review**

One MCP tool that handles GET requests and also POST, PUT, PATCH or DELETE requests will be rejected when its server is reviewed for the Anthropic Directory. Explaining safe versus unsafe use in the tool's description does not change the outcome; reading and writing have to live in different tools. This is one of the pass/fail Directory criteria as reported by the tool-design reference in the `mcp-server-dev` plugin's `build-mcp-server` skill, in the anthropics/claude-plugins-official repository.